A small theater sells seats through an old desktop box-office program that exposes nothing to other software. Its volunteer developer wrote a macro that clicks fixed screen positions, and it breaks whenever a window moves.

The computer use tool on Claude Platform lets Claude operate a desktop environment by taking screenshots and controlling the mouse and keyboard. With screenshots, Claude can look at what the program currently shows before choosing an action.

Computer use is an Anthropic-schema client tool: Anthropic publishes the schema and trains Claude on it, but the theater's application carries out each call. Claude responds with `stop_reason: "tool_use"` and a `tool_use` block requesting an action. The volunteer's code performs it in the desktop environment, whether that means capturing the screen, clicking or typing, and sends back a `tool_result`. No schema needs writing, though the code that performs the actions does.